A finance manager at a manufacturer reports that Claude offers her no company login, and that email and Google sign-in fail as well. Elena, the administrator, recently restricted both of the domain's logins to listed staff.

The domain uses split domains (several identity providers, or SSO applications, on one domain), in beta for parent organizations enrolled in centralized management on Enterprise plans and Claude Platform. It also requires SSO. On such a domain, a person offered no identity provider on the sign-in page can't use email or Google either.

Elena has two fixes if the manager should have access: add her to the provider's SCIM directory, or set the provider back to "Everyone at its domains".

Hiding carries the same risk. Elena shouldn't set every provider on this domain to "Hidden at sign-in" unless everyone signs in from the identity provider's app dashboard.